If none of a Claude Desktop third-party (3P) organization's Enterprise Admin Console settings apply in a developer's terminal or VS Code, look at what is deployed on that computer. A lone proxy variable in `managed-settings.json` makes Claude Code disregard the entire console, not just the overlapping values. The same goes for any setting in a macOS MDM profile for Claude Code or a Windows registry policy outside `HKCU`. Unless they name the organization, Claude Code ignores the console on any computer that has these Claude Code managed settings.